Concurrent sessions require one poller each: start as many copies of `./start.sh`, across terminals or hosts, as the number of sessions you want at once, and the environment's queue distributes the work. A single poller cannot do more, because the `ant` CLI ends a work item the moment the `--on-work` script returns, which forces `on-work.sh` to wait on its container. This is the scaling model of the docker-memory demo in Anthropic's claude-quickstarts repository.